**From a finished design chat to reusable steps**

The chat where you and Claude produced a launch design is the place to make that work repeatable. Go back to that conversation, not a new one, and ask Claude to capture the process the two of you followed. Wait for Claude to finish, then save what it produced. The result is a skill, Claude's term for steps written down for reuse, and you can give it a name along the lines of `launch-design-process`.